# Server-side compaction: how a long-running agent stays inside the context window

An AI agent built on the Claude API accumulates a conversation as it works. Whenever the agent calls a tool, both the call and the tool's result are added to that conversation, and all of it has to fit in Claude's context window. A long task such as writing a research report can take hundreds of tool calls, so the agent needs some means of shortening its conversation along the way.

Server-side compaction, a beta feature enabled with the beta header `compact-2026-09-04`, provides that means. Claude writes a summary of the conversation, and the summary takes the place of the older messages. Because the summary is much shorter than the messages it replaces, the agent has room to continue.

The developer drives the process, which has three parts:

1. **Measure.** After each response, check how large the conversation has become.
2. **Summarize.** When the conversation gets close to the context window, ask Claude for a summary.
3. **Swap.** Put the summary where the old messages were, and carry on with the task.

The swap has a cost. From that point on, the summary is Claude's only knowledge of the messages it replaced, and a detail that the summary omits is one Claude can't get back. Suppose a research agent read a figure in a tool result early in its task. If the summary mentions the figure, Claude still has it after compaction. If the summary skips it, Claude no longer knows it, and the agent has to send it again when a later step depends on it.